**Q: Which search tools does the AUTONOMAD plugin give Claude? Exact names, please.**

The AUTONOMAD travel plugin in the Claude marketplace lists five search tools:

- `search_hotels`
- `search_flights`
- `search_activities`
- `search_events`
- `search_dining`

Going by their names, they cover hotels, flights, activities, events and dining. All five share the `search_` prefix, which sets them apart from the plugin's seven other tools, such as `create_booking_intent` and `cancel_booking`. Together the two groups make up the twelve tools on AUTONOMAD's listing.